**Questions and Answers on the MCP Server Evaluation Guide**

*Where is the guide, and what is it for?*
It is the file `skills/mcp-builder/reference/evaluation.md` in Anthropic's anthropics/skills GitHub repository. It gives guidance on creating evaluations for MCP servers, which supply tools to LLMs. Those evaluations test whether LLMs can effectively use a server to answer realistic, complex questions with nothing but the tools provided.

*How much digging should a question demand?*
Deep exploration is mandatory, and the questions must be difficult. The guide suggests multi-hop questions made of multiple sub-questions and sequential tool calls, with each step benefiting from information found before it. Reaching niche information may mean paging through multiple pages of results or querying old data that is 1-2 years out of date.

*May a question cause a tool to return a very large result?*
Yes. Stress-testing return values is one of the guide's aims, and a question may elicit large JSON objects or lists that overwhelm the LLM.

*Which kinds of data should the LLM have to understand?*
The guide lists IDs and names, timestamps and datetimes (months, days, years, seconds), file IDs, names, extensions and mimetypes, and URLs and GIDs.

*Must every question be solvable with the server's current tools?*
No. The guide says not to let the MCP server restrict the kinds of questions created, and it accepts that some may not be solvable with the available tools.

*Can a question call for a particular output format?*
It can. The guide's examples are datetime vs. epoch time and JSON vs. Markdown.